The Claude Console is where a Claude API customer requests higher rate limits. One condition applies: the customer must already be using at least 50% of their current limits before they can make the request. A developer whose usage is at 30% of their current limits does not qualify yet, while one at 60% can ask for an increase.